When an issue lies in a third-party MCP server, the person to tell is that server's maintainer. MCP stands for Model Context Protocol. This routing is set by SECURITY.md, the security policy of the anthropics/claude-ai-mcp repository on GitHub, which treats issues with third-party servers as out of scope while it treats vulnerabilities in Claude.ai's MCP Connector as issues that should be reported.